Several agents at a freight brokerage work on shipments for weeks at a time. An engineering manager there is comparing ways to let them improve with experience and pass lessons between them, and she asks what Anthropic's option was actually tuned for.

Memory for Claude Managed Agents is a built-in memory layer, meaning it comes with the product and lets agents learn from every session. Anthropic calls it "intelligence-optimized" and describes it as balancing performance with flexibility. According to Anthropic, it is optimized against internal benchmarks for long-running agents that improve across sessions and share what they have learned with each other. That target matches her case on both counts: long duration and shared lessons. The benchmarks are Anthropic's own internal ones, so the optimization claim is the company's. Anthropic released the feature in public beta on the Claude Platform.